**Is it wasteful to promote a version that's already served?**

*My deploy job for the Claude Enterprise Plugins API skips the call when `served_version_id` already matches. Good optimization?*

Remove that shortcut if the pipeline is meant to determine what members are served. A pinned plugin handles versions saved in claude.ai differently depending on whether the pin was last set through the API or in claude.ai, and no field tells you which. A matching `served_version_id` therefore doesn't show that your pipeline set the current pin.

Send the request on every run, naming the version you want, even when it is already served:

```
POST /v1/organizations/plugins/{plugin_id}
```

Each successful request sets the pin through the API again. It also cancels any wait, meaning a stored version waiting for its content scan before being served.